"What exactly does this thing check?" Three people asked Ravi that question in one week. He is the design operations lead at a logistics firm, and he has been maintaining a hand-written list of brand rules that is already out of date.

His team uses /on-brand, a shared skill built in Claude Cowork from their brand docs. Claude can publish a brand-compliance summary as an artifact, so that anyone can see exactly what the skill enforces today. With the brand folder selected, Ravi sends:

```
Publish a one-page summary of what /on-brand enforces as an artifact for the whole company.
```

When the skill changes, Ravi needs to ask again, and the summary then shows the latest guidelines.